The `preview` field on an `AskUserQuestion` option stays optional in the TypeScript Claude Agent SDK, even after `toolConfig.askUserQuestion.previewFormat` is set. `AskUserQuestion` carries Claude's clarifying questions, and `preview` is a mockup for an option. Claude adds it where seeing the alternatives helps, as with layout choices and color schemes. It leaves the field out for yes/no confirmations and text-only choices. Rendering code therefore needs an `undefined` check first:

```typescript
for (const q of input.questions) {
  for (const opt of q.options) {
    if (opt.preview !== undefined) {
      // render opt.preview
    }
  }
}
```